How does a developer find the token consumption of a Claude API request that relies on MCP servers or on a server tool like web fetch? The token counting endpoint (`messages/count_tokens`) rejects the MCP connector and all server tools other than the advisor tool, so no advance count is available from it. The figure comes instead from sending the request to the Messages API and reading the `usage` object in the response.